Before a trade-show logistics company trusts its new alert for unapproved editors of security sign-offs, its engineer wants to trigger it on purpose without disturbing anything colleagues depend on.

The Security posture allowlist rule on Claude Platform runs in a SIEM (security information and event management system) against her own `allowed_user_ids` list:

```sql
type == "org_security_control_attestation_updated"
AND actor.type != "system_actor"
AND NOT (actor.type == "user_actor" AND actor.user_id IN allowed_user_ids)
```

To see it fire, she picks someone who can attest and is not on the list. That person attests to a control and then clears the attestation. The control should have no attestation and a result that no one relies on, because the attestation can change that control's result until it is cleared. Both activities can take a while to reach the Compliance API Activity Feed, so the alert may not appear right away.